**Claude keeps waiting on a hung job**

A background job has hung, and Claude calls `wait` once more each time your application reports no news. Giving up requires your application to end the async call. Stretching each wait has its own downside on the Claude API: the cache is lost if a wait outlasts the cache's lifetime. The repetition is possible because the time limit, taken from `timeout_seconds` and `max_wait_seconds`, applies to a single wait call only.